**`/employment-legal:cold-start-interview`**

This command is the first run of the `employment-legal` plugin in Anthropic's anthropics/claude-for-legal repository:

```
/employment-legal:cold-start-interview
```

It asks which states and countries the company has employees in, reads the handbook and three recent termination memos, and builds a jurisdiction-aware escalation table. The resulting configuration is stored at `~/.claude/plugins/config/claude-for-legal/employment-legal/CLAUDE.md`, where it survives plugin updates.